Looking through the parts of a newly installed data add-on, Rafael, a junior analyst at a bike-share operator, finds one that seems to be a box of shared commands. He wonders whether he is supposed to ask for it directly when he has a question about ridership.

He is looking at analytics-toolkit, one of the skills in Atlan's Analytics Agent plugin in the Claude marketplace. This skill is the Analytics Toolkit, the shared commands for a job's state, questions, sources, metrics and chips. It is used when another Analytics Agent skill says to run one of those commands, and it is not for a request on its own. Rafael's ridership question belongs with analytics-ask, the skill that answers data questions. The toolkit comes into play only when an Analytics Agent skill calls for one of its commands.